When a tide file is missing a column, the Python helper in a marina's berth-planning assistant crashes with a raw traceback. Its author reasoned that Claude would work out what to do, and she left the script without any usage notes.

The helper is bundled with an Agent Skill, where Claude runs utility scripts through bash and only their output consumes tokens. Anthropic's checklist sets three expectations for such scripts. They solve problems themselves and do not defer them to Claude. Their error handling is explicit and helpful. They have clear documentation.

For the marina, the script should check the columns itself and print a specific message, such as "Column 'low_tide' not found. Available columns: date, high_tide, low_water". Specific messages help Claude fix the issue. `SKILL.md` should document the call:

````markdown
**check_tides.py**: Verify tide file columns

```bash
python scripts/check_tides.py tides.csv
```
````